A Claude account sign-in and a Vertex AI sign-in leave different credentials in the local storage of Claude for M365. The Claude account sign-in stores an access token, together with a refresh token that the add-in uses to get a new access token. The Vertex AI sign-in stores a Google refresh token with the `cloud-platform` scope, as well as the OAuth client ID and client secret that the administrator configured.